**Our pipeline is supposed to only append to conversations, but I don't fully trust it. In Claude's Message Batches, can an item refuse to run if we accidentally altered the history behind a thinking block?**

Set `prefix_mismatch_behavior` to `"error"` on that item. When one of its thinking blocks fails the prefix check, which compares the content before the block with what was there when Claude produced it, the item resolves as `errored`.

```json
"params": {
  "thinking": {
    "type": "adaptive",
    "block_binding": { "prefix_mismatch_behavior": "error" }
  }
}
```

You have to ask for this explicitly. With the setting left unset, a batch item never gets the 400 error about a block bound to a different conversation: the API drops the invalid blocks or, on some models, can let them through.